When many agents must reach many services with no common layer between them, each pairing needs its own auth handling, tool descriptions and edge cases. Anthropic names this the M×N integration problem. It arises at scale from direct API calls, where the agent reaches a service by writing HTTP request code in a code-execution sandbox or by using a generic function-calling tool. Anthropic's April 2026 view is that direct calls are the usual starting point and remain adequate for a single agent and service, or a few integrations that need no reuse across agent platforms.